An operations team has a Managed Agents session that triages server alerts. Their handler takes a shortcut when the session goes idle: if `stop_details` is `null`, it records the turn as successful and moves to the next alert.

That shortcut can record a refused turn as a success. On the `session.status_idle` event in Managed Agents, `stop_details` is `null` on any turn that wasn't refused, but it can be `null` on a refused turn too. A `null` value therefore doesn't prove that the safety classifiers let the turn through. When `stop_details` is `null`, the handler still has to look at `stop_reason.type`. The complete test treats a turn as refused if `stop_details.type` or `stop_reason.type` is `"refusal"`. Streaming refusals in Managed Agents are in beta for all models on the Claude API and Claude Platform on AWS.